Before sending protected health information (PHI) to Claude through Microsoft Foundry, an organization should check whether it meets a set of requirements, because Claude in Microsoft Foundry is an eligible service only when those are met. The arrangement is obtained by request. Its name is HIPAA readiness, and Anthropic's page on data handling for Claude in Microsoft Foundry lists the requirements and whom to ask.